**Short version, please: is Claude Managed Agents covered by zero data retention?**

Generally not. Claude Managed Agents has the status "Not eligible" for zero data retention, usually shortened to ZDR. One exception exists: self-hosted Managed Agents under Legacy ZDR. Anything outside that combination falls under the default status.

The default fits how the product stores work. Sessions in Managed Agents are stateful resources, and their transcripts persist until you delete them. The ZDR status applies to the `/v1/agents`, `/v1/sessions` and `/v1/environments` endpoints. Managed Agents is in beta on both the Claude API and Claude Platform on AWS, and it requires the beta header `managed-agents-2026-04-01`.